**The `#request-requirements` anchor in the Opus 5.6 migration guide**

Under the heading "Request requirements," the Claude Opus 5.6 migration guide covers the settings that can cause the model to answer with a 400 error. Forced tool use, prefill, and sampling parameters are among them. The direct link is https://platform.claude.com/docs/en/models/opus-5-6/migration-guide#request-requirements. The migration guide as a whole deals with moving code from an earlier Claude model to `claude-opus-5-6`.